# Where Ruby differs: notes for message thread users

Most examples of the message thread helper (the SDK wrapper around the Messages API beta with header `message-threads-2026-08-12`, which avoids resending the conversation each turn) are easy to read across languages. Ruby departs from its neighbors in several spots.

**Streaming result.** Ruby streams a turn with `thread.stream(...)`, matching Python and TypeScript, and all three take the finished response from the stream. The accessor names differ: Ruby reads `stream.accumulated_message`, Python calls `stream.get_final_message()`, and TypeScript calls `stream.finalMessage()`.

**Structured output.** The format goes to `thread(...)` when the helper is created, as `output_config: {format: MyModel}`, and stays fixed for later turns. The parsed object is `reply.parsed_output`. By comparison, PHP's `send()` sets `parsed` on text blocks when `outputConfig` names a model class, and Go's `Send` unmarshals into the struct behind `Params.OutputConfig.Format.Schema`.

**Params.** `thread.params` holds the fields and full conversation for starting a new thread. Ruby is the one SDK whose params do not leave out the request options; every other SDK needs those passed again. One caution does apply to Ruby as well: a thread started from the params sends each message as originally given, `cache_control` breakpoints included, and the limit is 4.

**Tool runner.** The beta tool runner uses a thread by default. Ruby has two relevant spellings:

```ruby
thread.tool_runner                 # runner on this thread
tool_runner(..., thread: false)    # runner without a thread
```

The Python counterparts are `thread.tool_runner()` and `tool_runner(..., thread=False)`. Opting out happens when the runner is created.